Yusuf moved from a Windows PC to a MacBook and copied his Claude Code settings file across unchanged. He had turned the sandbox on in his own settings, yet it didn't seem to be doing anything. He couldn't tell whether the fault lay in his file or in something his company controls.

Running `claude doctor` checks both possibilities. Claude Code 2.1.353 (December 18, 2026) added two warnings to it on macOS and Linux. One flags Windows-style sandbox paths in your own settings. The other flags a managed `sandbox.enabled: false` that turns off your own sandbox setting.

```bash
claude doctor
```

If the first warning appears, Yusuf rewrites the copied paths for macOS. If the second appears, the managed setting is turning his own off, so he raises it with his administrator.